**Q: Planning our settings page. Should it have a cap slider and a "disconnect Claude billing" toggle, or does that live somewhere else?**

With Linked billing, customers handle those on Anthropic's pages. They approve your app on Claude's approval page and set any spend cap for it there. Once linked, they adjust the cap or unlink your app on the Linked platforms page:

```
https://platform.claude.com/keys/linked-platforms
```

A link from your settings page to that URL points them to the right place. Because these actions happen outside your product, your engineers should plan for changes that your app can't see as they occur. Linked billing is part of Claude Platform OAuth, a Beta Service, so endpoints and behavior can change.